An old customer access token stops working within a few minutes after your back end refreshes it, in Linked billing under the Claude Platform OAuth beta. Recovery relies on the sandbox's credentials file, where the new OAuth token has been written: the client can reload it and send the request with that token. With the TypeScript or C# SDK alone, expect that single request to fail and repeat it once, and the next request carries the new token. The Claude API status that signals the outdated token is `401`.